**Q: I sent `tools/list` to my JavaScript MCP server and expected a plain JSON body, but the reply starts with `event: message`. Is something broken?**

Nothing is wrong. A stateless Streamable HTTP server built with the MCP TypeScript SDK, like a minimal `roll_dice` server for Claude Code, answers `tools/list` (the request Claude uses to discover tools) with one server-sent event. The JSON-RPC result sits on the `data` line. Here it is with `inputSchema` shortened to `...`:

```text
event: message
data: {"result":{"tools":[{"name":"roll_dice","title":"Roll dice","description":"Roll `count` dice with `sides` sides each. Returns each roll and the total.","inputSchema":{...},"execution":{"taskSupport":"forbidden"}}]},"jsonrpc":"2.0","id":2}
```

Look in the `tools` array, where each entry shows the `name`, `title`, `description` and `inputSchema` you registered.